**Our repos mix several languages. Which package registries can a locked-down Managed Agents sandbox reach once package managers are allowed?**

For a Claude Managed Agents (beta) cloud environment with `limited` networking, `allow_package_managers` set to `true` adds these package hosts to those in `allowed_hosts`:

| Ecosystem | Hosts |
| --- | --- |
| Node.js | `registry.npmjs.org`, `registry.yarnpkg.com`, `nodejs.org` |
| Python | `pypi.org`, `files.pythonhosted.org` |
| Rust | `crates.io`, `index.crates.io`, `static.crates.io`, `static.rust-lang.org` |
| Go | `proxy.golang.org`, `sum.golang.org` |
| Java | `repo1.maven.org`, `repo.maven.apache.org`, `services.gradle.org`, `plugins.gradle.org`, `plugins-artifacts.gradle.org` |
| Ruby | `rubygems.org`, `index.rubygems.org` |
| PHP | `packagist.org`, `repo.packagist.org` |
| Ubuntu (apt) | `archive.ubuntu.com`, `security.ubuntu.com`, `ppa.launchpad.net` |

The flag also opens code hosting and container hosts. Go's two services accept only some `GET` and `HEAD` requests under `limited` networking. Anthropic maintains this host list and can change it.